A junior web developer at a bike rental company adds a feature that lets support staff see a visitor's page. He deploys it to a team test server whose address starts with `http://`, and the script behind the feature never loads.

The cause is the HTTPS requirement of the Zoom Cobrowse SDK: it does not load on HTTP sites. A production site must therefore be served over HTTPS.

For development, the `zoom-cobrowse-sdk` skill in the partner-built Zoom plugin (anthropics/knowledge-work-plugins) recommends two options. He can use a loopback host, an address that points back to his own machine, for local HTTP testing. If required, he can instead run a local HTTPS endpoint with a trusted or self-signed certificate. He moves his testing to a loopback host and confirms that the live site uses HTTPS before release.